`POST /rest/agile/1.0/epic/{idOrKey}/issue` moves issues into an epic in Jira Cloud's Agile API, with the epic identified in the path by its ID or key. A second path puts the word `none` in that position: `POST /rest/agile/1.0/epic/none/issue` removes issues from their epics. Both calls are listed in the API reference of the jira-api skill in Anthropic's claude-tag-plugins repository.

```
POST /rest/agile/1.0/epic/{idOrKey}/issue   # move issues into the epic
POST /rest/agile/1.0/epic/none/issue        # remove issues from epics
```